Claude itself can generate the JSON schema for a Claude API tool, which saves writing it from scratch. The schema is the description of a function's arguments that Claude reads when calling the tool. The process runs as follows:

1. Copy the code of your tool function.
2. Go to Claude and ask it to write a JSON schema for tool calling.
3. Include Anthropic's tool use documentation as context.
4. Let Claude produce a properly formatted schema that follows best practices.

The generated schema then gets copied into your code file.